**Why a hand-written Managed Agents poll loop can hang despite a timeout**

A Python loop that polls Claude Managed Agents events over raw HTTP can stay blocked indefinitely while a response dribbles in slowly. Every received byte resets the read timer, so the limit is never reached. This is how both `timeout=(5, 60)` for `requests` and `httpx.Timeout(120)` behave: they apply per chunk and place no ceiling on the whole call's length.